The idea-generation component of the Market Researcher plugin, found in the Claude marketplace, performs systematic stock screening and investment idea sourcing. It combines three methods: quantitative screens, thematic research and pattern recognition. The aim of combining them is to surface new investment ideas, and the component covers both long ideas and short ideas.